**Troubleshooting: streams that end early and uploads that never retry (Anthropic Ruby SDK)**

These entries cover Ruby applications that call the Claude API through the `anthropic` gem.

**Symptom: a stream stops after a fixed number of seconds while text is still coming in.**
Look for a `timeout` on `Anthropic::Client.new` or inside the call's `request_options`. A `timeout` configured in either place applies to streams too and ends one that outlasts it. Raise the value, or leave it off for streaming work.

**Symptom: a stream that went quiet fails about 5 minutes later.**
That is the default idle limit: a started stream fails after 5 minutes in which no data arrives. Change it with `stream_idle_timeout`, given in seconds on the client or per request. Passing `nil` means no limit.

```ruby
anthropic = Anthropic::Client.new(stream_idle_timeout: nil)
```

**Symptom: `Anthropic::Errors::APITimeoutError` is raised.**
A request timed out. The SDK retries timed-out requests by default, up to two times, so the exception can follow several attempts. Read `cause` on the error to find the underlying exception.

**Symptom: a failed file upload is not retried.**
Check what was passed as `file:` to `anthropic.files.upload`. A raw `IO` descriptor is accepted, but it turns retries off. The library cannot tell whether the descriptor points to a file or to a pipe, and pipes cannot be rewound. For a file on disk, pass a `Pathname` in its place:

```ruby
require "pathname"
file_metadata = anthropic.files.upload(file: Pathname("/path/to/file"))
```